**Troubleshooting Anthropic Terraform provider 0.2.0 after an upgrade from 0.1.0**

These symptoms come from changes in version 0.2.0, released 2026-12-15.

**"object required, but have string"**
`validate` and `plan` print this while the configuration still uses a string for a setting that became an object. Write `effort = { high = {} }` in place of `effort = "high"`.

**"Output refers to sensitive values"**
The `url` of `anthropic_beta_organization_webhook`, and of its two data sources, is now marked sensitive because it can carry a credential. Plans display `(sensitive value)` for it, and a root module output that passes it on fails. Add `sensitive = true` to the output.

**`terraform show` fails, or `terraform state show` prints nothing**
Both happen until the first `apply` or `apply -refresh-only` with 0.2.0; the empty `terraform state show` result applies to resources from 0.1.0. No manual work on the state is required, since the provider upgrades 0.1.0 state by itself.

**"Provider produced inconsistent result after apply"**
The first `apply` can end this way when it runs with `-refresh=false`, because state written by 0.1.0 doesn't hold the attributes that are new in 0.2.0. The change has still gone through, and the next plan is clean. Leaving the flag off that first apply is the recommended course.

**A return to 0.1.0 is wanted**
There is no way back after the first `apply` or `apply -refresh-only` with 0.2.0. Anyone who may need the old state should keep a copy of the state file.